`retired_buckets` lists old Cloud Storage buckets in the data controls of a Google Cloud project that uses Enterprise Frontier Safeguards (EFS), a beta feature on Google Cloud's Agent Platform. A bucket enters the list only after EFS has stopped using it for new data. SDK names differ by language:

- Java and PHP: `retiredBuckets`
- C# and Go: `RetiredBuckets`

The field is seen by retrieving the project's data controls with the beta data controls API on the Claude API.